Anthropic's "Seven security projects for defenders to start now," published December 18, 2026, tells incident response teams to plan for losing the tools they respond with. It lists out-of-band communications, break-glass accounts, and offline copies of runbooks and contact lists. Teams should also have retainers with an incident response firm and outside counsel, and know their notification deadlines. Where AI is part of the response, the article says to confirm it is approved for incident data and to apply now for Defense Access in Anthropic's Cyber Verification Program.